**Our team uses Claude Tag. Does Claude only do something when one of us @-mentions it, or can it act on a timer?**

It can act on a timer. Claude Tag supports routines, which are recurring pieces of work that Claude runs on a schedule. You tell Claude a single time what the job is and when it should happen. After that, Claude doesn't wait for a mention: when the scheduled time comes, it does the work and posts the results in the channel. A request that starts with "@Claude every weekday at 9am" and then describes what to read and what to post creates this kind of recurring job.